`claude-lock.json` is the file in which the `ant apply` CLI command records the ID of a Claude Managed Agents (beta) agent. In this setup, the agent is defined as a version-controlled file and synced with:

```bash
ant apply
```

Runtime code then has no agent to create. Each run loads the recorded ID and calls `sessions.create()` to start a session that references the agent.